`allowed_callers` is an optional array on a custom tool definition (`BetaTool`) in the Claude beta Messages API, served at POST `/v1/messages`. Each element is one of four strings: `"direct"`, `"code_execution_20250825"`, `"code_execution_20260120"` or `"code_execution_20260521"`. Because the field is an array, a tool can list more than one of these values, and because it is optional, a definition is valid without it.

```json
{
  "name": "get_weather",
  "input_schema": {"type": "object"},
  "allowed_callers": ["direct", "code_execution_20260521"]
}
```